**Troubleshooting: incomplete answers from web search in the Messages API**

The web search tool lets Claude search the web while handling a Messages API request. These entries cover cases where the full answer doesn't show up in your application.

**Symptom: the application shows only a fragment of the answer.**
Check how many text blocks your code reads. With web search, Claude's answer can come in several text blocks, and the searches sit in between them. Code that takes only the first or last text block drops the rest. Join every text block in the response to get the whole answer.

**Symptom: the response ends before Claude has finished.**
Look at the `stop_reason`. Usually Claude does all of its searching within one request, so your code sends the request and receives a finished answer. The exception is a long-running turn, which the API can pause. A paused turn has a `stop_reason` of `pause_turn`. To resume:

1. Take the content of the paused response.
2. Send it back as an assistant message.
3. Include the same tools as in the original request.

Claude then continues its work. Because most requests finish in one round, code that never checks for `pause_turn` can appear to work until a turn runs long.

**Symptom: web search isn't available after you move to another cloud platform.**
Not every cloud platform offers the web search tool. Check whether the platform you're calling Claude through is one that offers it.